**Turning an authorization code into an MCP access token**

An access token for an HTTP-based MCP server, sometimes with a refresh token at the authorization server's discretion, is the result of one request. That request repeats the `resource` value from the browser step, for example `https://your-server.com/mcp`, and adds the authorization code plus the PKCE verifier behind the `code_challenge` sent earlier. Clients of the Model Context Protocol (MCP, version 2026-07-28) address it to the `token_endpoint` listed in the authorization server's metadata, such as `https://auth.your-server.com/token`.